**The `ContextualVectorDB` constructor**

`ContextualVectorDB.__init__` in the Claude Cookbook guide "Enhancing RAG with Contextual Retrieval" (September 13, 2024) accepts `name`, `voyage_api_key=None` and `anthropic_api_key=None`. A key left as `None` is read from the `VOYAGE_API_KEY` or `ANTHROPIC_API_KEY` environment variable. The Python constructor creates a `voyageai.Client` for embeddings and an `anthropic.Anthropic` client for context generation. As a result, chunk text is sent to Voyage AI and document text is sent to Anthropic.

```python
def __init__(self, name: str, voyage_api_key=None, anthropic_api_key=None):
    if voyage_api_key is None:
        voyage_api_key = os.getenv("VOYAGE_API_KEY")
    if anthropic_api_key is None:
        anthropic_api_key = os.getenv("ANTHROPIC_API_KEY")
    self.voyage_client = voyageai.Client(api_key=voyage_api_key)
    self.anthropic_client = anthropic.Anthropic(api_key=anthropic_api_key)
```